# Self-test: compaction where Managed Agents and the Messages API both run

Compaction replaces older conversation context with a summary. These questions compare two platforms that offer it in beta through both the Messages API and Managed Agents: Claude Platform on AWS and Claude Models on Google Cloud (Anthropic managed).

**1. Which models do the two platforms have in common?**
Both list Claude Fable 5.2, 5.1 and 5, Claude Opus 5.6, 5.5, 5, 4.8, 4.7 and 4.6, Claude Sonnet 5.6, 5.5, 5 and 4.6, and Claude Haiku 5.5, for either API.

**2. A project depends on Claude Mythos 5.1. Which platform fits?**
Google Cloud (Anthropic managed), which adds Claude Mythos 5.2, 5.1 and 5 to the shared set. Claude Platform on AWS lists no Claude Mythos model for compaction.

**3. Would the answer hold for Claude Mythos Preview?**
No. Mythos Preview is absent from the Google Cloud (Anthropic managed) list and from the Claude Platform on AWS list.

**4. True or false: Claude Haiku 4.5 can use Messages API threshold compaction on these platforms.**
False. Claude Haiku 4.5 appears only under Managed Agents. It is the single model that Managed Agents adds to the Messages API list on these two platforms, and the same holds on the Claude API.

**5. A Claude Haiku 4.5 session runs in Managed Agents. What enables compaction, and what signals it?**
Nothing needs enabling, as compaction is always on there and keeps the session's history within the context window. An `agent.thread_context_compacted` event is emitted each time it occurs.